**Q: New to the Claude API here. After I send a message, is there some way to see why the reply ended and how many tokens went to caching or thinking? Or do I have to estimate that myself?**

No estimating is needed, because the response of Claude's Create a Message endpoint carries both pieces of information. It includes a stop reason, which tells you why the response ended. It also includes a usage object, the part of the response that reports token counts, and those counts include cache tokens and thinking tokens.

Read the stop reason when you want to know how a reply finished, and read the usage object when you want the cache and thinking numbers for that request.